**Our Enterprise org is set to Block all mobile apps. Can I give the executives a custom role with No restriction so they're exempt?**

No. When the organization's Mobile app restriction setting and a user's custom roles disagree, Claude applies whichever option is most restrictive. A role can tighten what the organization has chosen, but it can't relax it, so your executives would stay blocked from the Claude Mobile apps.

The same logic holds across several roles. If someone has three custom roles and just one carries a restriction, that one is enough to block them. To exempt a few people, leave the organization at No restriction and put the restricting role on everyone else.